**What might a changed `top_p` remove from Claude Opus 4.5 output?**

Setting `top_p` to something other than its default in a request to Claude Opus 4.5 meant that the reply might not be marked as AI-generated. The same was true of `temperature` and `top_k`, and of three more models: Claude Opus 4.6, Claude Sonnet 4.5, and Claude Haiku 4.5. The mark in question was Anthropic's text watermark, which the November 16, 2026 release notes said these models' text carried on supported platforms.